To end up with an app that can bill customers for Claude usage, a developer supplies a name, a redirect URI, one permission, and an acceptance of terms. The permission is `billing:attribution`, obtained by leaving **Bill and link to organizations** selected in the **What the app can do** area. Acceptance happens through the **I accept Linked Billing Terms on behalf of** checkbox for the organization, followed by **Continue**. All of this opens from the **Create** button at platform.claude.com/customers/oauth-apps, the Claude Console's OAuth apps page for Linked billing (beta).